**Checks and token redemption on Anthropic API connections**

For Anthropic API traffic, Claude Code's self-hosted Agent Proxy can cover a session's connections with one check, a description sent to Anthropic, and that check has no headers in it. Token redemption, where the proxy exchanges a runner's or session's token for its Anthropic token, can also send the request's unredacted path, minus the query string. At runner registration, these calls take the secret that the runner starts with to Anthropic so it can be checked.